**Writing a Rust service. How do I let Claude use the tools on a hosted MCP server?**

Set the `mcp_servers` API parameter. The Anthropic Rust SDK doesn't have client-side MCP helpers, the conversion functions that the Python, TypeScript, C#, Go, Java, PHP and Ruby SDKs offer for Model Context Protocol objects. For a remote server's tools, use the MCP connector, which lets the Messages API connect to the server without a separate MCP client. It is in beta, with the header `mcp-client-2026-11-21`. Pair each server with an `mcp_toolset` in `tools`:

```json
{
  "mcp_servers": [
    {
      "type": "url",
      "url": "https://example-server.modelcontextprotocol.io/sse",
      "name": "example-mcp",
      "authorization_token": "YOUR_TOKEN"
    }
  ],
  "tools": [{"type": "mcp_toolset", "mcp_server_name": "example-mcp"}]
}
```